**Zero data retention status of the grammar pipeline features**

Zero data retention (ZDR) status is "qualified" for Claude structured outputs, the feature for JSON responses that follow a schema. Prompts and Claude's outputs are not stored. The JSON schema is the only thing cached, for up to 24 hours since it was last used. Restrictions apply to Covered Models. The same terms extend to strict tool use, set with `strict: true` on tools, since it runs on the same grammar pipeline as structured outputs.